A plant that cannot answer some setup questions today can still finish setting up the Claude for Manufacturing plugin. Every group of questions can be put off, and a postponed group lands on a gaps list that names which skills are affected by the missing information. The design belongs to the interview run by the plugin's `onboarding` skill, which is meant to fit a single sitting and contains no question that stops setup.